**Cases behind `invalid_request` at `/v1/oauth/revoke`**

`invalid_request` from the Claude Platform OAuth (beta) revocation endpoint comes in the format that most of its refusals use: HTTP 400 with `error` and `error_description` in a JSON body. It covers these cases:

- The request had none, or more than one, of `token`, `connection_id`, and `user_profile_id`.
- An ID is malformed.
- A credential was placed in the URL query string.
- The user profile has too many connections for one request.

In the last case some connections might already have ended, so end the others one `connection_id` at a time.